**`enabled_via` on `claude_code.plugin_loaded`**

The `enabled_via` attribute tells how a plugin was enabled. Claude Code sends it on `claude_code.plugin_loaded`, the OpenTelemetry event logged per enabled plugin at session start. Its value is one of `"default-enable"`, `"org-policy"`, `"admin-install"`, `"seed-mount"` or `"user-install"`. A value of `"admin-install"` means the plugin is set to required or auto-install in **Organization settings** on claude.ai. Before v2.1.246, Claude Code reported those same plugins as `"user-install"` or `"seed-mount"`.